A new hire at a crop-forecasting startup has to explain, in a design review, what the scripts written by the yield-modeling agent can actually contact. She sees three network options and guesses that each one opens some set of addresses.

Only two of them do. A Claude Managed Agents (beta) cloud environment with `limited` networking has these settings, each with its own effect on code in the sandbox:

| Setting | Opens to sandbox code |
| --- | --- |
| `allowed_hosts` | The hosts you list, for any request, except Go's module services |
| `allow_package_managers` | The package manager hosts, including every repository and path on `github.com`, `gitlab.com` and `bitbucket.org` |
| `allow_mcp_servers` | No host |

The third opens nothing because Managed Agents connects to MCP servers from Anthropic's servers. For her review, the reachable set comes from the first two rows. Amazon Bedrock may lack some of these settings or use other defaults.